Your server, rather than the sandbox pod, calls the model and connects to MCP servers in a Kubernetes deployment of self-hosted Claude Managed Agents. Locking a sandbox down doesn't break either feature, even in the `closed` mode. It doesn't seal them either, because an agent is still able to pass data through a model call or an MCP server. The lockdown setting, `egress.mode` in `cma-values.yaml`, governs the sandbox's own traffic and nothing more.